Going file by file through a car-wash booking bot, a developer wants one rule for every `import httpx` line before adopting the `anthropic` Python SDK 1.x, whose HTTP layer is the fork `httpx2`. The rule depends on what each module does with the library.

Where `httpx` serves only the Claude client, aliasing the import is the whole edit, and the rest of the file stays as written:

```python
import httpx2 as httpx
```

Where the module also calls something else with `httpx`, such as the bot's calendar provider, both libraries are imported and only the objects bound for the SDK switch:

```python
import httpx
import httpx2
from anthropic import Anthropic

calendar_http = httpx.Client()
claude = Anthropic(timeout=httpx2.Timeout(60.0, connect=5.0))
```

The calendar calls never cross the SDK boundary, so they keep using the original package. The timeout object goes into `Anthropic(...)` and therefore has to be the `httpx2` version.